The Eddie AI plugin in the Claude marketplace lists two tools named for multicam footage, meaning footage shot on several cameras, and two named for transcripts. The multicam pair is:

```
create_multicam_group
assign_media_to_multicam_group
```

The transcript pair is:

```
find_transcript_segments
correct_transcript
```

Eddie AI's listing also says that multicam is synced and that Claude reads the transcripts while Eddie builds the edit.